A product manager at a travel-itinerary company configures her agent in the browser, without code. She found where to choose permitted websites, but sees no field for the traveler's rough location or for limiting how much page text gets read.

In the Claude Console, the agent form for Claude Managed Agents has allow-list and block-list controls for the web tools, `web_search` and `web_fetch`. The other two settings, `user_location` and `max_content_tokens`, are set in the agent's **Raw** view. These are the corresponding entries in the `configs` array of `agent_toolset_20260401`:

```json
[
  { "type": "web_search", "name": "web_search", "enabled": true,
    "user_location": { "type": "approximate", "country": "US" } },
  { "type": "web_fetch", "name": "web_fetch", "enabled": true,
    "max_content_tokens": 50000 }
]
```

`user_location` gives `web_search` an approximate location, and `max_content_tokens` caps the fetched text that `web_fetch` brings into context.